**Choosing settings for a file-scanning subagent**

"My main Claude agent plans a refactor, and subagents (separate concurrent requests, each with its own context) scan files for usages. Should I copy the main agent's model and effort into them?"

There's no need. On the Claude API, the subagents' model and effort level are a separate choice, and each should match the subtask, which here is scanning rather than planning. Evaluate any setting on the full refactor task: its total seconds, its quality and its cost. A subagent's own numbers are the wrong yardstick, because a quicker scan is only a win if the complete task improves.